**Our check run says REVIEW.md came from the default branch, "which is not protected against direct pushes." Did our instructions get used or not?**

The root ones did. `REVIEW.md` files hold a repository's review instructions for Claude Code's Code Review. The full message on the **Claude Code Review** check run is: "This review applied the repository's review instructions (REVIEW.md) from its default branch, which is not protected against direct pushes."

It means the review read the root `REVIEW.md` only. If you keep additional `REVIEW.md` files in subdirectories, this review didn't read them. Don't confuse it with the message saying the instructions "were not applied to this review: branch protection could not be confirmed", which means every `REVIEW.md` was skipped.